**Members keep asking our admins to turn on MCP connectors. Can I see how those requests were handled?**

The Compliance API records this as `admin_connector_request_resolved` in the activity feed at `GET /v1/compliance/activities`. The activity means that an admin approved or dismissed pending member requests to enable an MCP connector.

Three fields are specific to it. `decision` is `"approved"`, `"dismissed"` or `"unspecified"`. `mcp_server_id` is a string, and `resolved_count` is a number. Both approvals and dismissals use this one activity type, so read `decision` to tell them apart after filtering with `activity_types[]=admin_connector_request_resolved`.